`files.list` in the Files API, called with `scope_id=session.id`, is how a client reaches what a Claude Managed Agents (beta) agent wrote to `/mnt/session/outputs/`. The fetch happens once the session is idle. The `scope_id` argument requires the `managed-agents-2026-04-01` beta header on the `files.list` call. Sessions that ran an outcome (a rubric-graded task) use this general session-outputs mechanism, with no separate retrieval method. Self-hosted sandboxes lack the outputs directory.